**A cleanup ticket that needs a link**

The nightly spending summary for a weather-alert app has run on its new secret for several days. The developer is writing a ticket that asks a teammate to remove the previous secret, and she wants to paste in the exact address so that nobody has to hunt through menus.

Her company manages its organization in the Claude Console (`platform.claude.com`), and the job authenticates with a Console Admin API key, a stored secret that belongs to the organization and not to a person. Old keys of this kind are deleted on the Claude Console's Admin keys page, so the link for the ticket is https://platform.claude.com/keys/admin-keys. The order matters: deletion comes after the replacement is in use and its calls succeed. An Enterprise Admin API key, by contrast, is deleted on the API settings page in claude.ai.